What is this run called, what is it for, and which named stages does it have? When an agent in Claude Managed Agents (beta) launches a workflow run, meaning one execution of a multi-agent program that it wrote, a single event answers those questions with the name, the description, and the phases. Look on the session's event stream for `workflow_run.created` as the run begins.